Three specialists on a finance team have started sending example cases to an agent developer: one by spreadsheet, one by email and one as screenshots. Exports of past cases are due to arrive soon in yet another layout.

Anthropic's article "Don't let infrastructure slow down your agent build" gives three pieces of advice for collecting eval data. First, agree on a test case schema, a shared format for test cases, with the experts. A schema improvised for the first five test cases often has to be redone later.

Second, give the team an approved channel to submit test cases in that format. Third, make sure that tests from historical data and handwritten expert test cases conform to one coherent test set. For this developer, that means settling the format with the three specialists, naming the approved channel and fitting the exports to the same schema.